**Bug report? `auto_raise.expires_at` is yesterday, yet the member still has the higher spend limit. Shouldn't it have dropped the moment it expired?**

That's expected behavior. In rows from the Claude API's List Effective Spend Limits endpoint (`GET /v1/organizations/spend_limits/effective`, beta, Claude Enterprise organizations only), `auto_raise` describes an automatic raise of a member's per-user limit. Its `expires_at` is an RFC 3339 datetime marking when the raise expires, and that moment is the start of the limit's next period.

Expiry and reversion are separate events. The limit holds its raised amount until Anthropic reverts it, which happens some time afterward. During that gap you'll see an `expires_at` in the past alongside the raised figure. To learn the limit currently in effect, read the row's `amount` instead of inferring it from the timestamp.